Eleven operations each for Phone Devices and Phone Roles, eight for Phone Numbers, five each for Provider Exchange and Provision Templates, four for Private Directory and two for Phone Plans: these are some of the tag groups in an inventory of Zoom Phone API endpoints, all served from the base URL `https://api.zoom.us/v2`. The inventory follows Zoom's official API Hub OpenAPI document. It ships with the Zoom plugin for Claude, found under `partner-built/zoom-plugin` in Anthropic's knowledge-work-plugins repository on GitHub, as the file `skills/rest-api/references/phone.md`.